Sending a user profile with a request doesn't mean it will reappear when Anthropic opens a Safety Case (a request to investigate messages) in Enterprise Frontier Safeguards (beta): the `user_profile_id` key can be missing. A message's Transcript may be unavailable too, either because Anthropic kept no copy and the location is `null`, or because the object is absent. The message itself is identified by `item_id`, the Messages API response's `id`. These fields live in the file's `transcripts` array, where an entry with no kept copy looks like this:

```json
{ "item_id": "msg_01XFDUDYJgAACzvnptvVoYEL", "object_key": null }
```